# Exercise: which cached days are stale?

A reporting tool cached Claude Enterprise Analytics API results for November 15 to 22, 2026. On November 23, 2026, Anthropic announced three undercount fixes. Work out which cached days could change for each.

**Given**

1. *Web searches (live November 23).* The top-level `web_search_count` in List User Activity had missed some search tools that Claude uses in chats. The recovered searches came mostly from Chat and Cowork unified. First affected day: November 17.
2. *Connectors (live November 23).* In chats reached by the session counting change, Get Connector Usage had left connector users out of `individual_auth_distinct_user_count` and `managed_auth_distinct_user_count`. For most organizations, most of them were now included. First affected day: November 19.
3. *Projects (scheduled for November 24).* Get Chat Project Usage, and List User Activity filtered by `project_id`, had left out some project chat messages, such as those sent after a chat moves into a Cowork cloud session. Most were to be counted. First affected day: November 20.

All days are UTC, and no fix recounted earlier data.

**Solution in Python**

```python
from datetime import date

FIRST_DAY = {
    "web_search": date(2026, 11, 17),
    "connector": date(2026, 11, 19),
    "project": date(2026, 11, 20),
}

def may_be_stale(fix, day):
    return day >= FIRST_DAY[fix]
```

Six cached days can change for web searches, four for connectors, and three for projects. November 15 and 16 stay as they are. Two cautions apply: project data should be pulled again only after the November 24 fix is live, and a cached connector `null` may come back as a number.